**Worked example: turning a Claude API token report into dollars**

A team has already read its token counts from `GET /v1/organizations/analytics/usage`, one of the two endpoints of the Usage and Cost Analytics API. It now wants to know what those tokens cost. The dollar profile comes from the companion endpoint, queried over the identical date range so that the two reports line up:

```
GET /v1/organizations/analytics/cost
  group_by[]=model
  group_by[]=cost_type
  group_by[]=token_type
  starting_at=<same start as the usage read>
  ending_at=<same end as the usage read>
```

The team sums the `amount` field across rows. That field is denominated in cents, so an illustrative sum of 125000 means $1,250.

Each grouping contributes something different. With `token_type`, the cache split appears in dollars, which puts a price beside the usage report's `uncached_input_tokens`, `cache_read_input_tokens`, `cache_creation.ephemeral_5m_input_tokens`, `cache_creation.ephemeral_1h_input_tokens` and `output_tokens`. With `cost_type`, the charges `web_search`, `code_execution` and `session_usage` show up as separate rows.

Next the team asks how much of its work already goes through batch processing. It repeats the call with `group_by[]=service_tier` added, and the batched share becomes visible. Had this been a Claude Enterprise organization, that last read would not apply, because such an organization cannot split by service tier, API key or workspace. On a seat-based Claude Enterprise plan there is a further limit: the cost endpoint and the usage endpoint both reflect usage credits only.